"Chats per active member" is a depth signal in Claude Enterprise analytics. Depth signals measure reliance rather than reach, and this one shows how much each active member relies on Claude. When it is low for a group, the admin looks at fit, asking whether the Claude surfaces and connectors available to that group match the workflows its members actually have.